An accessibility engineer at a community college is adding captions and emoji reactions to a Windows lecture app built on Zoom. She guesses the pointer types from the getter names, as she did for audio and chat, and the names that she guesses do not match.

Most Zoom Windows Meeting SDK controllers, the objects that operate each feature, share the word "Meeting" with their getters: `GetMeetingChatController()` returns `IMeetingChatController*`. Some interfaces drop that prefix even though their getters keep it. The Zoom plugin's architecture guide, in Anthropic's knowledge-work-plugins repository, shows two:

```cpp
IClosedCaptionController* captionCtrl = meetingService->GetMeetingClosedCaptionController();
IEmojiReactionController* emojiCtrl = meetingService->GetMeetingEmojiReactionController();
```

Captions use `IClosedCaptionController`, and emoji reactions use `IEmojiReactionController`. She keeps "Meeting" in each call on `meetingService`, the `IMeetingService` pointer, and leaves it out of the two types.